**Self-test: thinking plus tool use on the Claude API**

A support bot has thinking enabled and one tool that fetches account status. Answer each question, then read on.

**1. A customer sends the first message and Claude decides to call the tool. What goes in, what comes out, and what is billed as output?**
The input is the tools configuration and the user message. The output is thinking, a text response and a tool use request. Each of these occupies the context window, and everything on the output side, thinking included, is billed as output tokens.

**2. The tool returns. What does the next request contain?**
Every block of the first turn, followed by the `tool_result`. The thinking block travels with its tool results and is not left out.

**3. The bot replies and the customer asks something new. What happens to the first thinking block if you pass it back?**
It depends on the model, since the completed cycle's thinking no longer has to stay in context. Claude Haiku 4.5 strips previous thinking blocks, so the API discards it for you. Claude Haiku 5.5 keeps them by default, so the block stays until you clear it with thinking block clearing.

**4. Late in a long chat on Claude Haiku 4.5, a response holds partial thinking and no answer. How is that possible?**
Output counts toward the context window as input does. When the conversation reaches the limit while the model is still in its thinking block, the output is cut off there and the turn ends without a text response.